**Code review: porting a Python tool-use agent to Claude Sonnet 5.6**

The pull request moves an agent built on the Messages API to `claude-sonnet-5-6`. Its description lists five behaviors kept from the old implementation: it sets `temperature`, forces a tool call with the `tool` choice, ends `messages` with a prefilled assistant turn, shortens old turns between loop iterations, and leaves `thinking` unset. The reviewer's comments follow.

**`temperature`: remove.** Claude Sonnet 5.6 requests must leave out all three sampling parameters, namely `temperature`, `top_p`, and `top_k`. Including one can get a 400 back.

**Forced tool call: rework.** This model takes `auto` or `none` as the tool choice. Switching from `tool` to `any` isn't a fix, because both values force tool use and both can fail with a 400. Use an alternative to forced tool use.

**Prefill: remove.** A prefill is an assistant turn placed last in `messages`. Ending the list that way can trigger a 400 on Claude Sonnet 5.6.

**Shortening old turns: blocking.** The loop sends the model's thinking blocks back on each iteration. Whenever it does, all content ahead of those blocks has to remain unchanged, so rewriting earlier turns can cause a 400.

**Unset `thinking`: fine.** Omitting the field is valid, as is the type `"adaptive"`.

These points cover the five request rules. For comparison, this call passes review, including its handling of the response by block type:

```python
client = anthropic.Anthropic()

response = client.messages.create(
    model="claude-sonnet-5-6",
    max_tokens=4096,
    messages=[{"role": "user", "content": "..."}],
    output_config={"effort": "medium"},
)

print(f"Stop reason: {response.stop_reason}")
for block in response.content:
    if block.type == "text":
        print(block.text)
```